`docker-compose.yaml` in the MCP tunnels quickstart for Claude Platform (research preview) defines three services. `mcp-proxy` and `cloudflared` together form the tunnel stack, the pair of containers that lets Claude reach a private MCP server. `hello-mcp` runs the sample MCP server beside them. Each service uses the same restart policy, shown in this excerpt with the other keys omitted:

```yaml
services:
  mcp-proxy:
    restart: unless-stopped
  cloudflared:
    restart: unless-stopped
  hello-mcp:
    restart: unless-stopped
```